# Setting up the HTTP layer for Claude file uploads: TypeScript or Python

Receiving files from Claude needs the low-level `Server` in either MCP SDK, serving MCP revision 2026-07-28. The extension involved, `io.modelcontextprotocol/files`, is experimental. What you configure depends on the language.

**If you use TypeScript** (`@modelcontextprotocol/server` 2.4.0, served with `createMcpHandler`), the choice concerns body parsing on `/mcp`:

| Situation | What to do |
| - | - |
| No lazy authentication | Run no body parser on `/mcp` |
| Lazy authentication needs a parser | Use `express.json({ limit: "4mb" })` and an Express error handler that doesn't log the request |
| Considering `createMcpExpressApp()` | Avoid it, because it adds `express.json()` |

Two problems explain the table. With its defaults, that parser refuses any call larger than 100 KiB. Express can also write an unreadable call to the log along with its `requestState`.

**If you use Python** (`mcp` 2.3.0), import `Server` from `mcp.server.lowlevel`, advertise uploads, and serve the app with sign-in turned on:

```python
FILES = "io.modelcontextprotocol/files"
server = Server("example", on_list_tools=list_tools, on_call_tool=call_tool)
server.extensions[FILES] = {"upload": {}}
app = server.streamable_http_app(
    json_response=True,
    transport_security=TransportSecuritySettings(allowed_hosts=["mcp.example.com"]),
    auth=AUTH,
    token_verifier=TOKEN_VERIFIER,
)
```

You define `AUTH`, an `AuthSettings` from the SDK, and `TOKEN_VERIFIER`, an object with an async `verify_token` method. Leaving them out lets a request without a token through to your tool.

**In both languages**, the handler for `tools/list` (`listTools`, or `list_tools` in Python) has to guard itself. Catch its exceptions and throw error `-32603` with your own wording, adding `from None` in Python. An uncaught exception's text can otherwise end up with Claude or in your logs, including any URL it contains.